The upgrade checklist at a dental-supply distributor asks for the server API key, and the value in the config reads `<pick-a-strong-server-api-key>`. Nobody replaced the placeholder when the catalog agent first went live on self-hosted Claude Managed Agents 0.16.0.

That sample value is publicly known. When upgrading from 0.17.0 or earlier, the new release doesn't start with it. Replace it on the release that is running now, at a moment when no session is running. Generate the new key with:

```bash
openssl rand -hex 32
```

Once the servers restart, any client still sending the sample key gets a `401` error, so every client needs the new value.

Someone may have used the sample key in the meantime. Revoke any environment key that you don't recognize, and check your agents and vault credentials for changes.